**A developer coming from the Claude API asks:** I want a shell smoke test against `global.anthropic.claude-opus-5-6` on Amazon Bedrock. The model name goes in the JSON body, right?

**Answer:** On the `bedrock-runtime` InvokeModel API, the model ID is part of the URL path. The `global.` prefix there selects a global endpoint, which routes dynamically for maximum availability. The body carries `anthropic_version`, `max_tokens` and `messages`, and cURL signs the call with `--aws-sigv4` using your AWS credential variables:

```bash
curl https://bedrock-runtime.us-west-2.amazonaws.com/model/global.anthropic.claude-opus-5-6/invoke \
  --aws-sigv4 "aws:amz:us-west-2:bedrock" \
  -u "$AWS_ACCESS_KEY_ID:$AWS_SECRET_ACCESS_KEY" \
  -H "x-amz-security-token: $AWS_SESSION_TOKEN" \
  -H "content-type: application/json" \
  -d '{
    "anthropic_version": "bedrock-2023-05-31",
    "max_tokens": 1024,
    "messages": [{"role": "user", "content": "Reply with OK."}]
  }'
```

The access key pair goes in `-u`, and the session token travels in the `x-amz-security-token` header.